**I want page 3 of our member list from the Claude API. Where does the page number go?**

There is no page number to send. The beta List Users endpoint, `GET /v1/organizations/users`, uses cursor pagination, meaning that you name an object by its ID and the API returns the page next to it. Two query parameters act as cursors. With `after_id`, you get the page of results immediately after the object with that ID. With `before_id`, you get the page immediately before it.

```bash
curl "https://api.anthropic.com/v1/organizations/users?after_id=user_01WxYzAbCdEfGhJkMnPqRsTu" \
    -H 'anthropic-version: 2026-10-21' \
    -H "Authorization: Bearer $ANTHROPIC_API_KEY"
```

To reach the third page, fetch the first, pass its `last_id` as `after_id`, then repeat that step with the second page's `last_id`.